`accept(...)` on a `JsonValue`, the Anthropic Java SDK's raw JSON type, takes a `JsonValue.Visitor` and lets code inspect the value by its type. The visitor's methods include `visitNull`, `visitBoolean`, `visitNumber`, `visitMissing`, `visitString`, `visitArray` and `visitObject`. Any method left unimplemented delegates to `visitDefault`, which throws unless it is overridden. The visitor below handles only booleans and numbers, so a string value would reach `visitDefault` and throw.

```java
String label = value.accept(new JsonValue.Visitor<>() {
    @Override
    public String visitBoolean(boolean b) {
        return "boolean";
    }

    @Override
    public String visitNumber(Number n) {
        return "number";
    }
});
```